Adjusting client settings is the wrong response when a request for a page of Claude Managed Agents session events returns its headers and then hangs. Check the path for a stray `/stream` suffix, since `GET /v1/sessions/{id}/events/stream` is long-lived and hitting it by mistake is a likely cause. The other likely cause is a stall on the server side. Report the problem, because the paginated `GET /v1/sessions/{id}/events` is meant to answer immediately.